More evidence than the cost comparison delivered is sometimes wanted after an eval-driven search has settled on a model and effort level for a Claude app. Running extra model-and-effort pairings for reassurance is not the approved way to obtain it, because the model×effort walk already ended once no unprobed pairing projected cheaper than the incumbent and the extension trigger was quiet. One route for spending on information beyond the walk is approved: the declared quality-reference cell.